**One question, two tool requests**

Suppose a user of an application built on the Claude API asks, "What's 10 + 10 and what's 30 + 30?" and a calculator tool is available. The question contains two calculations, and Claude might ask for both at once by putting two separate calculator tool use blocks in the same reply. An application therefore cannot assume that a response contains only one tool request, because Claude can request multiple tool calls in a single response.